The Databases on AWS plugin, which offers guidance on the AWS database portfolio, is marked Verified under the developer tier on its Claude marketplace listing. The marketplace explains the label in these words: "Verified plugins come from developers whose identity Anthropic has verified." The tier is therefore a statement about the developer behind Databases on AWS, namely that Anthropic has verified who that developer is.